The Personal account option in Claude's Microsoft 365 connector lets someone connect an Outlook.com, Hotmail, Live, or MSN account. According to Anthropic's changelog, it is available on four plans: Free, Pro, Max, and Ultra. No admin is needed to set it up. Users on Team and Enterprise plans aren't shown this option.